**How to create a Managed Agents session that starts working immediately**

In the Claude Managed Agents beta (header `anthropic-beta: managed-agents-2026-04-01`), one CreateSession call can mount a repository, cap spending and start the agent loop. This JSON body does all three:

```json
{
  "agent": "agent_abc123",
  "environment_id": "env_abc123",
  "resources": [
    {
      "type": "github_repository",
      "url": "https://github.com/owner/repo",
      "authorization_token": "ghp_...",
      "checkout": { "type": "branch", "name": "main" }
    }
  ],
  "initial_events": [
    { "type": "user.message", "content": [{ "type": "text", "text": "Review the auth module." }] }
  ],
  "budget": {
    "type": "limit",
    "max_list_cost": { "amount": "2500", "currency": "USD" }
  }
}
```

1. **Choose what to check out.** The `checkout` field of a `github_repository` resource takes a branch, as shown, or an exact commit written as `{type: "commit", sha: "..."}`. Drop the field and you get the repository's default branch.

2. **Seed the work.** Events placed in `initial_events` are delivered as the session is created, and the loop begins within that same call. You can include up to 50. Only two kinds qualify: `user.message` and `user.define_outcome`, the event that describes a goal with a rubric. The list is validated as a whole, so it passes or fails together.

3. **Set the cap now.** `budget` is a hard ceiling on what the session spends at list prices. Write `amount` as an integer string counted in cents: `"2500"` above means $25.00, and `"500"` would mean $5. The currency must be `USD`. The field is optional, but creation is your only chance to attach it. A later session update can change or remove an existing budget and cannot add one to a session that began without it.